**Q: I'm new to the Claude for Manufacturing plugin. Can you walk me through what the custom-connector skill does from start to finish?**

The skill's quick-start workflow has nine moves. It identifies the system precisely (vendor, product, version, on-prem or cloud) and scopes the need to one data flow. Next it works the access ladder, its ordered list of seven ways to reach a system, and reports the finding and its tier before building anything. It picks the tier and records why and what was ruled out. Credentials are handled narrowly and never enter the conversation. It then builds only what was scoped, maps it onto the consolidated schema, tests against real data, shows the result back and asks what is still missing. Last, it says how the connection will break.